An `invalid_request_error` after moving an older computer use integration to Claude's toolset can come from leftover parameters. Display settings have no place in the entry, since coordinates follow the pixel space of the screenshots your application returns, so remove `display_width_px`, `display_height_px` and `display_number`. Zoom is toggled as a member tool in `configs`, so drop `enable_zoom`. Member names come fixed with the toolset version, so delete `name`. Any one of these five causes a `computer_toolset_20260801` entry to be refused.